**Improved vision capabilities: what changed with Claude Opus 4.5 and Claude Opus 4.6**

The improved vision capabilities of Claude Opus 4.5 and Claude Opus 4.6 are measured against previous Claude models. Both perform better on image processing and on data extraction, and the gain is especially noticeable when the context holds multiple images. Computer use benefits too: the two models interpret screenshots and UI elements more reliably than their predecessors.